"Capture Intent" is the first step of creating a skill in the `skill-creator` skill from anthropics/claude-plugins-official. It covers the case where the current conversation already holds a workflow the user wants to capture, for example when the user says "turn this into a skill". Claude then extracts answers from the conversation history first: the tools used, the sequence of steps, corrections the user made, and the input/output formats observed. The user may need to fill in gaps and should confirm before Claude proceeds to the next step.